**New here. The Compliance API download endpoints all want an ID. Where am I supposed to get one?**

Mostly from chat messages. In the Claude Enterprise Compliance API, files and artifacts are fetched by ID and aren't listed on their own, so you collect IDs from the place where each item appears:

- **Chats:** call Get chat messages and read the `files`, `generated_files`, and `artifacts` arrays on each message. Any of these arrays can be `null`.
- **Project-level uploads:** call the project attachments endpoint.

There is one exception. List code artifacts lists its artifacts directly, and Claude Docs documents are among them. Code artifacts aren't in a message's `artifacts` array, and the list doesn't identify the chat that each one came from.